**We audit spend across several hundred groups per day on Claude Enterprise. Can `cost_report` give me all of them?**

Not when a time bucket has more than 100. The legacy Claude Enterprise `usage_report` and `cost_report` endpoints keep at most the top 100 groups in each bucket, so the rest of that bucket's groups aren't returned.

For complete coverage, use the Usage and Cost Analytics API (beta): `/v1/organizations/analytics/cost` for cost and `/v1/organizations/analytics/usage` for tokens and requests. It returns a row for every combination that has data. Its `limit` counts rows per page, from 1 to 1,000, so read all the pages to collect every group. Combinations with no usage or cost have no row.